Noor publishes a Claude Code plugin through a third-party marketplace. She edits the plugin's listing, but users who already installed it report that nothing has changed. Meanwhile, one user with a customized git setup says that his plugin download now fails.

Claude Code 2.1.340 explains both reports. For plugins from third-party marketplaces, most edits to a plugin's marketplace listing now reach users only with a new version or a reinstall. Noor can release a new version, or her users can reinstall the plugin.

The failed download may come from a second change in that release: plugin downloads fail when git can't apply an address rewrite from the user's git template. Such a rewrite is git's `insteadOf` setting, so that user should check the `insteadOf` entries in his git template.